To find out how many turns a goal-based loop in Claude Code has taken and how many tokens it has used up to now, enter the goal command with nothing after it. With arguments the same command sets a success condition, as the first line below does; the second line reports turns and token usage. As described on June 30, 2026, the command is `/goal`.

```
/goal get the homepage Lighthouse score to 90 or above, stop after 5 tries.
/goal
```